**Where Enterprise connector permissions are enforced**

Connector permissions, set in Claude Enterprise custom roles for members whose role is "Custom," are enforced on Anthropic's servers. They consequently apply on every Claude surface that routes connector traffic through Anthropic. Claude on web and desktop gets full enforcement, and Claude Cowork (cloud and desktop) works the same as web. Claude Mobile on iOS and Android is enforced too. In Claude Code, blocked tools are rejected and appear as disabled.